To view and try out the tools that a Python MCP (Model Context Protocol) server offers, a developer first connects the Python MCP SDK's browser-based MCP Inspector to the server. In the version 1 layout, a navigation bar then presents sections that include Resources and Prompts alongside the one needed for this job, which is the Tools section. Note that `mcp dev` launches version 2 now.